`--release` is the mode of the legal-hold skill, in the litigation-legal plugin of Anthropic's claude-for-legal repository, that closes a legal hold, usually when the matter closes. Before doing so it confirms that the matter is truly over: not on appeal, not likely to reopen, and with the statute of limitations passed on related claims. The skill warns that after release custodians may begin deleting material, so a release at the wrong time creates spoliation exposure.